Tokens from `ant auth login`, the browser sign-in of the Anthropic CLI, are narrow by construction. Each one is tied to a single organization, and to one workspace at most. The Claude API then limits what it shows to the resources belonging to that workspace, so the agents, sessions and files of any other workspace stay out of view for that token. Running `ant auth status` displays the workspace that is currently active.